**My workspace ARN doesn't grant user profile access**

*I'm on Claude Platform on AWS. I allowed `aws-external-anthropic:GetUserProfile` with my workspace ARN as the `Resource`, assuming profiles are permissioned per workspace. The grant isn't working. Is my ARN wrong?*

The ARN is probably fine, but it is the wrong kind of scope. User profile actions on Claude Platform on AWS are account-scoped, meaning they are authorized at the account level in the same way as `ListWorkspaces`. A statement whose `Resource` is a workspace ARN, in the form `arn:aws:aws-external-anthropic:{region}:{account-id}:workspace/{workspace-id}`, does not grant them.

Set `Resource: "*"` on the statement instead. That applies to all six actions: `CreateUserProfile`, `GetUserProfile`, `ListUserProfiles`, `UpdateUserProfile`, `DeleteUserProfile`, and `CreateUserProfileEnrollmentUrl`.